Rafael, who builds data-cleaning skills, has two long logs of an agent at work, one from the run that won a blind test and one from the run that lost. He wants to find the point where the losing run went off course.

The Post-hoc Analyzer agent of the skill-creator plugin reads both of these execution transcripts in Step 3 and compares their execution patterns. It asks four questions. How closely did each run follow its skill's instructions? What tools were used differently? Where did the loser diverge from optimal behavior? Did either run encounter errors or make recovery attempts? The last question covers the winner as well as the loser, so errors and recoveries in the winning run get examined too. The third question is the one that targets Rafael's concern.